On Monday a new backend developer joins a small agricultural software firm, and on Friday a contractor leaves. Amara, the firm's only IT administrator, has to give the first person access to the team's AI coding tool and take it away from the second.

If the firm runs Claude Code through the Claude apps gateway, both tasks happen in its identity provider, the system that holds employees' sign-in accounts. Onboarding the new developer means adding them to the identity provider. Offboarding the contractor means removing them from it. This fits how the gateway handles access: developers log in with corporate SSO (single sign-on), and the gateway replaces a cloud credential for every developer. The gateway itself is a self-hosted control plane for Claude Code on Amazon Bedrock, Google Cloud, or Microsoft Foundry.